**"Skip the archived folders," sent in the middle of a file search**

While an agent is still running search tools, its user adds, "Skip the archived folders." The application wants that note absorbed into the current job, not treated as a fresh task. With Claude Sonnet 5.5 or Claude Haiku 5.5, the note goes into the `user` message that returns the tool results, as a `text` block following the final `tool_result`. With other supported models, such as Claude Opus 5.6, the Messages API approach is to relay it right after the next tool result as a mid-conversation system message.